**Q: How does the model-update skill in anthropics/financial-services turn revised estimates into a new value for the stock?**

Step 4, "Valuation Impact", recalculates valuation using the updated estimates. Its table shows Prior, Updated and Change for four rows:

- DCF fair value
- P/E (NTM EPS × target multiple)
- EV/EBITDA (NTM EBITDA × target multiple)
- Price Target

DCF stands for discounted cash flow, and NTM means next twelve months. P/E is price to earnings, so that row multiplies forward earnings per share (EPS) by a target multiple. EV/EBITDA is enterprise value to earnings before interest, taxes, depreciation and amortization, and its row multiplies forward EBITDA by a target multiple.